**Policy Denied audit log and VPC Service Controls in Claude Tag**

The Policy Denied audit log is where Google Cloud records a VPC Service Controls perimeter refusing a request from Claude Tag's federated agent access. Look for it in the project that holds the workload identity pool or the service account. On Claude's side, this refusal appears as `injection failed` with HTTP 502, without naming the cause. Adding an ingress rule fixes it.